The upgrade check comes before any step-down when selecting a Claude API model for cost. It asks whether the workload runs a model one or two generations behind the current one in the same tier. If so, changing the model string can be the cheapest lever, and Anthropic's published runs often found the cheapest upgrade to be the new model at a lower effort setting. Measure before assuming a saving: Claude Fable 5.2 at default effort cost more per solved task than Claude Fable 5.1 on a coding benchmark.